**Protecting parts of an app from score-driven edits**

A user who lets Claude change anything that improves an eval score usually still has something that cannot move. The app might have to keep a certain tone, retain a tool that a contract requires, or carry a compliance disclaimer. For this reason, the `/claude-api hillclimb` workflow asks what to leave alone before it starts iterating, however broad the permission to edit. The answer becomes the off-limits list, and no round may violate it, including a round where the edit seems likely to move the target metric.